The owner of a camping-gear rental business wants a morning tally of last night's bulk job, in which Claude wrote packing tips for every product. The current Go report counts each returned row as a success, which hides the requests that produced nothing.

In the Message Batches API on Claude Platform, a request ends in one of four ways: succeeded, errored, canceled or expired. The Go SDK gives each outcome its own type, and a type switch on `result.Result.AsAny()` tells them apart. Below, `result` is the value of `stream.Current()` while iterating `client.Messages.Batches.ResultsStreaming`.

```go
switch r := result.Result.AsAny().(type) {
case anthropic.MessageBatchSucceededResult:
    counts["succeeded"]++
case anthropic.MessageBatchErroredResult:
    counts["errored"]++
    fmt.Println(result.CustomID, r.Error.Error.Message)
case anthropic.MessageBatchCanceledResult:
    counts["canceled"]++
case anthropic.MessageBatchExpiredResult:
    counts["expired"]++
}
```

With `counts` declared as a `map[string]int`, the report shows four separate numbers, and only the first represents finished packing tips.